**Preflight checklist before reusing your `ant` CLI login in another HTTP client**

The `ant` CLI is the command-line tool for the Claude API. Its login can be shared with `curl` or any other program that makes HTTP requests. Work through these four checks before sending anything.

1. **Is this a CI job?** If the request will run in continuous integration (CI), leave this checklist and use Workload Identity Federation. Otherwise, continue.

2. **Have you signed in?** The credentials come from `ant auth login`. Once that is done, they are usable for direct calls to the Claude API from the HTTP client of your choice.

3. **Whose login is it?** Run the status command and read the organization and the workspace that it reports:

   ```bash
   ant auth status
   ```

   Look for a warning as well. The command tells you when an environment variable is overriding your login, which is worth knowing before you trust the result of a test.

4. **Can you get a token?** An access token is the string that the other client presents to the API. This command outputs it:

   ```bash
   ant auth print-credentials --access-token
   ```

   The token that appears is the active profile's. If you keep more than one profile, confirm your organization and workspace in step 3 before you copy the output anywhere.

With all four checks passed, give the token to your client as a bearer token in the `Authorization` header.